# Code review: a finance agent on the Python Claude Agent SDK

The submitted change is meant to report headline figures from `CLAUDE.md` (the agent's persistent memory file) and to run calculation scripts. Comments compare it with the Claude Cookbook tutorial "The chief of staff agent" (September 12, 2025).

```python
async with ClaudeSDKClient(
    options=ClaudeAgentOptions(
        model="claude-opus-5-5",
        cwd="chief_of_staff_agent",
    )
) as agent:
    await agent.query("How are our finances? Do some calculations.")
```

**Comment 1: match the script-running configuration.** For Python scripts, the tutorial passes an `allowed_tools` list with Bash and Read, plus project setting sources:

```python
from claude_agent_sdk import ClaudeAgentOptions

options = ClaudeAgentOptions(
    model="claude-opus-5-5",
    allowed_tools=["Bash", "Read"],
    cwd="chief_of_staff_agent",
    setting_sources=["project"],
)
```

**Comment 2: name the script and its inputs.** "Do some calculations" identifies neither. The tutorial's query does both: "Use your simple calculation script with a total runway of 2904829 and a monthly burn of 121938."

**Comment 3: say which numbers you want.** An agent on `claude-opus-5-5` may prefer detailed data files such as CSVs when they exist. If the headline summary in `CLAUDE.md` is the goal, the prompt should ask for it explicitly, for example with "high-level financial numbers from context".

**Comment 4: extend CLAUDE.md.** The version in this change lists only company facts. Company information and standards are one of four recommended ingredients. Please add high-level context and strategy, pointers to where the detailed data lives, and guidelines on when high-level numbers are appropriate versus detailed ones. The file works as an "onboarding document", while the CSVs act as "source systems" to be queried when precision matters.